**Q: We aren't writing a standalone monitoring plan for our trial. I assume a short overview in the protocol is still enough under the NIH/FDA template in Anthropic's clinical-trial-protocol skill?**

No, an overview is not enough in that case. The template, found in the anthropics/healthcare GitHub repository, says a separate clinical monitoring plan (CMP) should describe in detail who will conduct the monitoring, at what frequency it will be done, at what level of detail it will be performed, and how monitoring reports are distributed. If a separate CMP is not used, the template instructs you to include all of those details in the protocol itself, in Section 10.1.7, Clinical Monitoring.